A startup founder's pitch deck, built with Claude Slides, has grown to fourteen slides, and the investor meeting allows ten minutes. He has also rewritten the team slide by hand and wants that wording to survive.

A change to a whole Claude artifact is requested in the conversation beside it. An artifact is the work that Claude builds and keeps open alongside the chat, and requests like "Cut this to five slides" or "Restyle this in our design system" apply to all of it.

Because he has edited the deck by hand, he should say what to keep when he asks Claude for the rework. The same holds for a hand-edited design. His message becomes: "Cut this to five slides, and keep the team slide as I wrote it."